`kind`, `ref` and `alt` are the three fields of an input attachment entry in a `/claude-api hillclimb` eval of a Claude app. `kind` gives the artifact type, `ref` gives the path to the file, and `alt` describes it. For a case that takes a source PDF as input, the runner adds this to the case's row in `results.jsonl`:

```json
"attachments": [{"kind":"pdf","ref":"baseline/inputs/case_3.pdf","alt":"source doc"}]
```

The full report viewer then shows the PDF above the first user turn.